The skill-creator guide, part of the plugin-dev plugin in anthropics/claude-plugins-official, sets rules for pacing Step 1, the stage where Claude collects concrete examples of how a new skill will be used. Claude is told not to put too many questions into a single message, so that users are not overwhelmed. It should begin with the most important questions and follow up as needed. The step concludes once there is a clear sense of the functionality the skill should support.